Finding that reasoning is being dropped on Claude Mythos 5.1 is only a start; someone has to locate the edit responsible. Take a per-turn reminder that the application injects and then strips. A useful entry says what kind of edit it is, which file and line perform it, which class of traffic runs through it, and whether it was intended. A Claude API preserved-thinking migration report captures these as the pattern, the site (file:line), the traffic class and "Deliberate?".